**The `[1m]` variant for Opus 4.6 and Sonnet 4.6**

`[1m]` is a suffix on a model ID that selects the 1M token context window variant. In Claude Code on Google Cloud's Agent Platform (formerly Vertex AI), Opus 4.6 and Sonnet 4.6 need this variant to reach 1M. The setup wizard presents a 1M context option when it pins either one. For a pin you set manually, append the suffix yourself:

```bash
export ANTHROPIC_DEFAULT_SONNET_MODEL='claude-sonnet-4-6[1m]'
```